Deal Setup is the first step of the deal-tracker skill in Anthropic's investment-banking plugin (repository anthropics/financial-services). It tells Claude to capture eight things per deal: the deal name or code name in the form "Project [Name]", the client (the seller or buyer name), the deal type, the role, the deal size as expected enterprise value, the stage, the assigned team, and key dates. The team field lists the MD (managing director), VP (vice president), Associate and Analyst.